An attribution key, in the Anthropic Sandbox Runtime library, is the value under which violations are stored while a wrapped command runs. The violations it groups include seatbelt log lines, seccomp events and proxy denies. By default the key is the wrapped string itself. Two functions retrieve violations using that same key: `annotateStderrWithSandboxFailures(key, stderr)` and `getViolationsForCommand(key)`.